**Amazon Bedrock-format requests that fail after a gateway relabels the response**

If a gateway changes the media type of an Amazon Bedrock-format response on its way to Claude Code, the request fails. Such responses need to arrive as `application/vnd.amazon.eventstream`, unmodified. A gateway serving the Anthropic Messages format uses another value, `text/event-stream`, for its streamed responses. In both formats the value goes in the `content-type` response header, one of the headers that Claude Code reads from a gateway.